# Reference: Claude Code directories with their own retention rules

Most session data in `~/.claude` is deleted by a cleanup sweep once it is older than the `cleanupPeriodDays` setting, 30 days by default. The four locations here add to that rule or replace it.

| Location under `~/.claude/` | Holds | How deletion differs |
| - | - | - |
| `skills/.trash/`, `plugins/.trash/` | Skills and plugins removed by the claude.ai sync, available for recovery | Can be earlier than the cutoff |
| `plugins/data/.set-aside/` | Data directories of plugins from a marketplace your organization replaced with a same-named one | Age starts on the day of the move |
| `backups/` | Earlier versions of `~/.claude.json`, copied when the file is rewritten | Limited by count as well as age |
| `sessions/` | Small files for each running session | Tied to session exit |

**Trash.** Items arrive after events such as turning one off on claude.ai or ending the sync. A folder over 7 days old with three newer copies can go early, and so can folders when `.trash/` exceeds 1,024.

**Set-aside data.** A shorter `cleanupPeriodDays` in project settings has no effect here. Keeping a directory requires moving it elsewhere before the sweep reaches it.

**Backups.** Claude Code retains the five newest copies and one of any version it couldn't parse. Past the cutoff, the last copy holding your configuration is deleted too. A new copy of the current file remains if it parses, holds your configuration and is under 8 MiB.

**Sessions.** One of these files detects concurrent sessions and crashes, and each is removed on exit. They don't reveal whether a session on another machine or container is running, so when `~/.claude` is shared that way, `claude agents --json` can omit a running session.